**Q: First call with my JSON schema is slow, later ones are fine. Why?**

With structured outputs on the Claude API, the schema you send in `output_config.format` has to be turned into rules that limit what the model can write. That work happens on the first request with a new schema, which is why it takes longer. The rules then stay cached for 24 hours after their last use, so a schema in regular use keeps skipping the wait. Two situations bring the delay back: changing the schema, and using it so rarely that the cached rules expire. Keep the schema stable across requests to avoid paying the first-request wait again.